Lint in anthropic-sdk-ruby, the repository of the `anthropic` gem, has three parts: rubocop, `steep check` for the RBS signatures, and the Sorbet type checker. The Sorbet step is:

```sh
srb typecheck --dir examples
```

CI therefore type-checks the examples on top of `rbi/`. A bare `bundle exec srb tc` never looks at `examples/`, and the repository's CLAUDE.md says this is how "green locally, red in CI" has happened. The `--dir examples` form is the one to use after touching examples or any signature they use.